**How to create a capped session and start it (Claude Managed Agents, Python SDK)**

These steps use the Claude Managed Agents beta, where a session is an agent instance within an environment. They assume a `client`, plus an `agent` and an `environment` created earlier. On Amazon Bedrock, most Managed Agents session samples need changes.

**1. Create the session with its budget.** A budget caps the session's cost at public list rates. Include it now, since a session created without one can't be given one afterward. A budget set at creation can still be changed or removed later.

```python
session = client.beta.sessions.create(
    agent=agent.id,
    environment_id=environment.id,
    budget={
        "type": "limit",
        "max_list_cost": {"amount": "125", "currency": "USD"},
    },
)
print(session.id, session.budget.max_list_cost.amount)  # sesn_01... 125
```

**2. Confirm the cap.** The response carries it in `session.budget.max_list_cost.amount`. The printed `125` is in cents and means $1.25 USD.

**3. Send the task.** Because the request had no `initial_events` (the optional list of events delivered at creation), the session is registered but no work has begun. A `user.message` event starts it:

```python
client.beta.sessions.events.send(
    session.id,
    events=[
        {
            "type": "user.message",
            "content": [
                {"type": "text", "text": "List the files in the working directory."}
            ],
        },
    ],
)
```

The environment's sandbox began provisioning back in step 1, before any event arrived, so the agent's first tool call does not wait on it. To merge steps 1 and 3, put the first event in `initial_events` on the create request.